**Triggers for the testing-strategy skill**

The testing-strategy skill in Anthropic's Engineering plugin lists its triggers in the `description` field at the top of its SKILL.md file. Five phrases are named there, followed by a general condition about testing approaches, coverage or test architecture:

```yaml
name: testing-strategy
description: Design test strategies and test plans. Trigger with "how should we test", "test strategy for", "write tests for", "test plan", "what tests do we need", or when the user needs help with testing approaches, coverage, or test architecture.
```

A request can therefore qualify by its wording or by its subject.